**`deploymentDisplayName` and `deploymentDisplaySubtitle`**

`deploymentDisplayName` is a string key in Claude Desktop on 3P that holds the organization name users see, for example in the sidebar and in announcements. Left unset, the app shows the inference provider's name, or none. With the Admin Console the value is set automatically. `deploymentDisplaySubtitle`, also a string, adds optional detail after the display name in the account-menu header and is not available in the Admin Console. Both keys date from version 1.24012.0.